# Design note: governing headersHelper commands across a Claude Code fleet

**Context.** Our private plugin registry issues short-lived tokens, so our marketplace's `url` source sets `headersHelper`, a command whose JSON output Claude Code (v2.1.238 or later) sends as HTTP headers. We want that command to run, and we want managed settings to block helper commands from other marketplaces.

**Decision.** Declare our marketplace in managed settings and add:

```json
{
  "disableCommandPluginSources": true
}
```

This value blocks `headersHelper` commands, yet Claude Code still runs the command for a marketplace declared by managed settings. `allowManagedHooksOnly` has the same blocking effect and the same exemption, except when `disableCommandPluginSources` is explicitly `false`, which lifts its block on helpers.

**Delivery.** How the settings reach the machine changes what users see.

- With a managed settings file on the machine, the marketplace's command runs with no prompt, background marketplace refreshes included. User settings and a `--settings` file behave the same way.
- With server-managed settings, an interactive session in which Claude Code asks for approval holds the command until the user approves the delivered settings. Where Claude Code skips the dialog, the command runs without asking.

**Prompts we can't rely on.** From v2.1.339, some typed forms of `/plugin install` run a plugin's `headersHelper` command or `command` source with no prompt, and the user sees it only afterward. One form is `<plugin>@<marketplace>`, typed or chosen from the command's suggestion list, when the marketplace is the official one or is declared in user settings, a `--settings` file, or managed settings. The other is a git address such as `owner/repo`, given alone or after `--marketplace`. Because our marketplace is declared in managed settings, plugins from it fall under the first form.